# Incident review (illustrative): refused requests in the workspace without EFS

**Setting.** A platform serves Claude to business customers on Claude Platform. It has one workspace with Enterprise Frontier Safeguards (EFS) on and one without it. Access Transparency was on for the platform's whole organization.

**What happened.** The team onboarded a customer that serves Claude to its own users. Requests from those downstream users were sent through the workspace without EFS, and Anthropic refused them.

**What was done correctly.** Downstream traffic had its own user profile, distinct from the profile for the customer's internal use, and the team had recorded which was which. All downstream users were handled together as one customer without EFS. Their profile was unmarked, meaning the platform had not marked it as eligible, and each request carried its ID.

**Cause.** An unmarked profile isn't approved. Anthropic can refuse its requests when Access Transparency is on for the workspace without EFS or for the entire organization. The team should have asked its Anthropic account team how to serve these customers before sending the first request.

**A fix that was rejected.** One engineer proposed moving the traffic to the EFS workspace. That is never allowed for a customer without EFS: EFS covers every request in that workspace, and the platform's bucket holds its safety data.

**Actions.**

1. Hold the affected traffic and ask the account team how to serve it.
2. Check Access Transparency at both the workspace and organization level before launching any customer who is ineligible for EFS, or who gets neither EFS nor zero data retention (ZDR) from the platform. Such customers all use unmarked profiles in the workspace without EFS.
3. Send questions about EFS for the downstream users to the account team too.